How does a large company keep ahead of an AI model that changes every few months, and where do the systems it builds on that model break? Those questions, along with an account of what was actually built, framed a Code with Claude London session featuring monday.com, Doctolib and Delivery Hero. Its description calls them three of Europe's fastest-scaling tech companies and says their bets on Claude all differed. The title of the session is "Building AI-native at enterprise scale: monday.com, Doctolib and Delivery Hero."